Anthropic's guide "The AI Investment Firm" describes where firms begin with AI and how some advance. Most start by giving employees a chat assistant, which they can use for drafting emails or doing research. The firms that move up the maturity ladder connect Claude to the systems their teams use and trust it with more complex work. Employees build fluency as well, going from using Claude on single tasks to running several workflows in parallel.